**The Gleap plugin for Claude**

Gleap is a plugin in the Claude marketplace, listed at claude.com/marketplace/plugins/gleap. It lets a person work a Gleap support queue from Claude. A support queue here means the customer tickets waiting in the Gleap inbox. The listing describes the plugin this way: "Work your Gleap support queue from Claude: triage the inbox and draft grounded replies to tickets, sent only after you approve them."

That description names two jobs and one condition. The jobs are sorting the inbox and writing replies. The condition applies to the replies: a drafted reply is sent only after the user has approved it.

Three components make up the plugin. One is a connector named Gleap, which connects to mcp.gleap.ai. The other two are skills, each of which covers one task and states the kinds of request it is meant for. Their names are `draft-support-reply` and `triage-inbox`.

The word "grounded" in the plugin's description is explained by the `draft-support-reply` skill. According to the listing, this skill drafts a reply to a Gleap support ticket on two bases: the help center and the customer's history. It is intended for use when Claude is asked to answer a ticket, reply to one, respond to one, or write a customer response. Its product is a draft, and the plugin's approval condition decides whether that draft reaches the customer.